**If I re-upload a plugin to Claude for Government with the same or a lower version number, is it ignored?**

It isn't ignored. Replacement is decided by the `name` in the manifest at `.claude-plugin/plugin.json`. If that name matches a plugin you already added, the upload replaces it, regardless of how the two version numbers compare.

Change the `version` on every upload anyway, so that older Claude Desktop versions pick up the replacement. For example, if the plugin you added has this manifest:

```json
{"name": "acme-skills", "version": "1.0.0", "description": "Agency writing skills"}
```

then keep `acme-skills` as the name in the next upload and give it a `version` other than `1.0.0`.